A consulting firm's tools directory shows "shared since" dates beside plugins that employees built themselves. One analyst says he was given a plugin in spring, yet the directory shows August.

The date comes from `granted_at` on a share object in the Claude Enterprise Plugins API. A share records who the owner of a member-owned plugin has shared it with, and `GET /v1/organizations/plugins/{plugin_id}/shares` returns entries like this:

```json
{
  "type": "plugin_share",
  "plugin_id": "plugin_01Mr2wP7sU3aJ8vX5cY6nS9t",
  "target": { "type": "organization_member", "user_id": "user_01WCz9BvGLdMYRUMmcAxMWvW" },
  "granted_at": "2026-08-20T15:12:00Z"
}
```

The fields are `type`, `plugin_id`, `target` and `granted_at`. `granted_at` is when the share was given. If the owner later changes the share in claude.ai, it becomes the time of that change. An August edit would explain the date, so "granted or last changed" is the more accurate label.